A nonprofit's program director is adding five grant writers to the organization's Claude Team plan. She plans to make them all Admins, worried that the basic role won't let them start conversations with Claude or organize their work by funder. The extra access is unnecessary. On Claude Team and Enterprise plans, all four built-in roles (User, Admin, Owner and Primary Owner) can create and modify chats and use projects. The User role therefore covers the writers' daily drafting. Admin would add the ability to invite members, remove members and cancel invitations, none of which grant writing requires. Using projects is distinct from enabling public projects, which only Owners and the Primary Owner can do.